**`openssl req -x509` for a tunnel-only CA**

`openssl req -x509` generates the certificate authority (CA) for the "Your own CA" option of a Claude Enterprise MCP tunnel. Run it with OpenSSL 3 in a new, empty directory, and use the result for this tunnel alone.

```bash
(umask 077; openssl req -x509 -newkey ec -pkeyopt ec_paramgen_curve:secp384r1 \
  -pkeyopt ec_param_enc:named_curve -nodes -sha384 -days 1825 -keyout ca.key -out ca.crt \
  -config <(printf '%s\n' '[req]' prompt=no distinguished_name=dn x509_extensions=ca \
    '[dn]' 'CN=MCP Tunnel CA' '[ca]' basicConstraints=critical,CA:TRUE,pathlen:0 \
    keyUsage=critical,keyCertSign,cRLSign subjectKeyIdentifier=hash))
```

Don't substitute your company CA. The key is readable by anyone who can read `data/` on Docker Compose or the namespace's Secrets on Kubernetes.